**How to Troubleshoot a Zoom App That Only the Admin Can Use**

"Why can only the admin use it?" is one of the frequent forum questions addressed by "Enterprise App Deployment (Account-Wide Install / Approval)", a use-case guide in the Zoom plugin for Claude (`partner-built/zoom-plugin` in Anthropic's knowledge-work-plugins GitHub repository). The same guide covers the neighboring questions of how to deploy an app to an entire company and how to let other users use it. Its common fix patterns can be worked through as a checklist.

1. **Look at the audience and the install flow.** Confirm that the app is configured for the people who are meant to use it and for the right way of installing it.

2. **Confirm scope approval.** Scopes are the permissions an app requests. Make sure the ones the app requires have been approved.

3. **Ask whether the scopes changed.** If they did, ensure that users have re-consented.

4. **Check policy when users are blocked.** In that situation the guide points to the Marketplace policies set by the account admin.

The last two checks depend on a condition. Re-consent is tied to a change in scopes, and the review of account admin Marketplace policies is the guide's response to users being blocked. The checks on audience, install flow and scope approval are stated without any such condition. The guide calls these common fix patterns, and it links to `marketplace-publishing.md` and `../references/marketplace.md` for related material.